Every Friday, Amara compiles a status summary on her laptop, then pastes it into Slack for the events team. Her colleagues see nothing until she has finished and posted it.

She can hand the job to Claude Tag, which is Claude working inside a team's Slack channels. The work runs in an ephemeral cloud sandbox, meaning a temporary working environment in the cloud, not on her local machine. When Claude has worked through the task, it posts the result back into the Slack conversation.

Amara types `@Claude` in the events channel along with her request, such as pulling together what is still open from that channel. The summary lands in the thread under her message. Because she asked in a channel, everyone there can see the result, use it, and build on it, and she has nothing to paste.